**We run a forwarding proxy on each laptop and pointed Claude Desktop on 3P at it with an `https://` loopback address, since that seemed the better choice. Now `pip` and `curl` can't connect in tasks. What's wrong?**

The scheme is the problem. Those commands run in the sandboxed shell, an isolated environment, and an `https://` loopback proxy cannot pass TLS verification from inside it, so the shell's commands fail to connect. The app logs a warning at sandbox start when it sees that combination.

Whenever the managed key `egressProxyUrl` (Claude Desktop 1.44121.1 or later) points at a local forwarding proxy on the device, write the address as `http://127.0.0.1:<port>`. Quit and reopen Claude Desktop after the edit, because the key is read once at launch.